**Where the OEE formula for a plant's daily report comes from**

Multiplying availability, performance and quality gives a plant's OEE:

```
OEE = Availability × Performance × Quality
```

When Claude prepares a daily production report with Anthropic's Claude for Manufacturing plugin, this definition is meant to be read before any figure is calculated. It lives in `reference/oee.md`, an OEE reference file belonging to the plugin's `daily-production-report` skill, and the file itself tells Claude to load it ahead of any computation.